Users of a customer-support MCP server complain about long waits at peak hours, yet the developer's fixed-rate test at the same traffic level reports comfortable latency.

The gap may come from how the MCP Inspector paces calls. By default `--load-rate` is closed-loop: when a slot (a scheduled moment to start a call) arrives and no worker is free to take it, the slot is dropped. A server too slow for the rate is therefore sent fewer requests, and its latency looks healthier than its users would see. `--load-open-loop` keeps the rate grid as the arrival schedule instead:

```bash
mcp-inspector --cli <server> --method tools/call --tool-name search \
  --tool-arg query=mcp --load --load-rate 40 --load-duration 30 \
  --load-concurrency 10 --load-open-loop
```

The flag needs either `--load-rate` or `--load-step-by rate`. With the latter, all stages of the stepped run are open loop.